# Worked example: leaving, returning to and deleting a background session

Priya runs Claude Code v2.1.268 and uses agent view, the research-preview screen opened with `claude agents`, to follow a background session that is investigating a flaky test.

**1. Stashing a draft.** She attaches to the row to enter the full conversation and starts typing a follow-up prompt. It isn't ready, so she stashes it with `Ctrl+S`.

**2. Stepping out mid-answer.** She opens the `/btw` overlay, and while it is still answering she detaches with `←`. This works because v2.1.257 allowed detaching with the overlay open, even mid-answer. On an earlier version, `←` would not have detached her while the overlay was up. When she next attaches, the overlay reopens.

**3. Coming back much later.** The session idles long enough for its process to stop. Once the process has started again, `Ctrl+S` in the opened session brings her draft back, since v2.1.257 moved the stash from the running process to the session itself. Before that release the draft would have been gone, as it would after stopping and reopening the session.

**4. A refused delete.** With the work finished, she deletes the session, but her `WorktreeRemove` hook can't remove the session's git worktree. The refusal tells her the cause, including how the hook ended and the start of its stderr, detail that v2.1.268 added. The same release named the cause when git was the one that failed. On a previous version, the row for a hook failure would have read only:

```text
worktree could not be removed (WorktreeRemove hook failed)
```

She would have had to look in the debug log, the only place the hook's stderr went.